A platform engineer has forked Anthropic's agent demo into her own AWS account. She has already granted the missing logging permissions, yet her container still leaves no trace in CloudWatch. She wonders where the output is going.

The archived repository anthropics/riv2025-long-horizon-coding-agent-demo, built for the AWS re:Invent 2025 demo, records this failure in LEARNINGS.md. The cause was a log group name. The Makefile configured the OTEL exporter, which writes the container's logs to CloudWatch Logs, to target:

```
/aws/bedrock-agentcore/runtimes/<RUNTIME_ID>
```

AWS Bedrock AgentCore actually creates the group as:

```
/aws/bedrock-agentcore/runtimes/<RUNTIME_ID>-DEFAULT
```

The ADOT sidecar routes logs by the `x-aws-log-group` header. With the wrong name in that header, CloudWatch never received any container logs, even after the IAM permissions had been fixed. The drop was silent. Here `<RUNTIME_ID>` is the placeholder for the AgentCore runtime ID.